Three friends have volunteered to try the new registration path for a wine-cellar inventory app. Its developer assumes that the only way to show them Claude's account prompt is to have it enabled on the public listing and hidden from everyone else.

That arrangement isn't possible. With sign-up from your connector (Signing in with Claude beta), the dialog box offering **Continue with Claude** can't be limited to testers after Anthropic turns it on. The tool for a private trial is the connector's test page on claude.ai, which should be used first. It displays the dialog box at each click of **Connect** or **Test again**, so the friends can repeat the flow as often as they need. Testing there doesn't start a review, which means the developer decides separately when to ask Anthropic to review the connector.